A knowledge-management lawyer has been asked to write down deadline rules for an automated system and must decide where to spend her limited hours. The firm's cases span federal courts and many state trial courts. The README for the `docket-watcher` managed-agent template in Anthropic's anthropics/claude-for-legal repository tells deploying teams to ship the deadline-mapper, the component that applies configured rules to produce deadlines, a local-rule table for every court in the portfolio. It notes that federal rules can be encoded once, while state trial courts and individual judges are "where the landmines live." That points her effort toward the state courts and the judges. Any court still missing from the tables should produce `confidence: low` plus `needs_verification: true` and never a silent default. Configuring these jurisdiction rules is required before the cookbook works in production.